A browser context or a half-filled cart is short-lived, yet a Model Context Protocol (MCP) server without sessions still has to let a model refer to it across tool calls. Two measures make an identifier suitable here, alone or combined: limiting how long the object lives, and restricting its discoverability to the principal who created it. Ownership of the state stays on the server, which checks authorization each time, while the client keeps only a name. SEP-2567, created on 2026-03-11, calls that name an explicit state handle.